When a teacher asks for a science lesson plan, the guidance on science pedagogy comes from one subject-specific file that is loaded for that subject. The skill doing the loading is `k12-lesson-plan-creation`, one of the agent skills included with Claude for Teachers and published in the anthropics/k12-teacher-skills repository on GitHub. The file it brings in is headed "Science — lesson pedagogy" and is named `references/science.md`.